**Q: Which exit codes break a Claude Code skill's `` !`cmd` `` lines?**

Those lines are injected commands: shell commands that Claude Code runs before sending the skill to Claude, inserting their output in place. Under the default `bash` shell, every non-zero exit code counts as a failure, and a failure aborts the entire skill invocation.

There is a single carveout. When a search or comparison command on Claude Code's list exits with code 1, Claude Code treats that as a normal result and injects its output. The carveout stops there: an exit code of 2 or higher fails even for those commands. Any command outside the list fails on exit code 1 as well. The list of covered commands depends on the shell, so a skill with `shell: powershell` and the PowerShell tool enabled uses a different set.